**When in startup should C# tracing for the Claude API be set up?**

Before the earliest request whose spans you want to capture. If a console program sends a Claude API request as its opening step and that request should show up in OpenTelemetry, the tracing setup goes above it. What gets registered at that point is the tracer provider, the collector that subscribes to the Anthropic C# SDK's spans. Once it exists, an `AnthropicClient` built with no extra options delivers its spans there.

```csharp
// 1. Register the provider.
using var tracerProvider = Sdk.CreateTracerProviderBuilder()
    .AddSource("com.anthropic.sdk.csharp*")
    .AddConsoleExporter()
    .Build();

// 2. Create the client; traced calls follow.
AnthropicClient client = new();
```